A sales-research assistant on Claude Opus 5.5 reaches a CRM through the MCP connector, and the server's tool list isn't pinned. Its developer wants to learn, before customers do, whether Claude Fable 5.2 will reject any conversations.

The risk is the prefix check on Claude Fable 5.2, which returns a 400 error when `system`, `tools`, or earlier messages change mid-conversation and thinking blocks are sent back. Anthropic provides a test for prefix check failures. Before switching production traffic, the developer runs it against the model in current use, which can be Claude Fable 5.1 or, as here, Claude Opus 5.5.

The unpinned tool list calls for a second run against `claude-fable-5-2`. A tool list that changes between requests counts as an edit for Claude Fable 5.2 thinking blocks. For Claude Fable 5.1 or Claude Opus 5.5 blocks it doesn't, so the first run can't reveal that problem.